**Q: Just show me some valid MCP tool names, please.**

SEP-986, the Model Context Protocol (MCP) proposal for tool name format created on 2025-07-16, lists four valid examples:

```
getUser
user-profile/update
DATA_EXPORT_v2
admin.tools.list
```

Together they show the range of styles the proposal permits. `getUser` mixes lowercase and uppercase letters, `user-profile/update` combines a dash with a forward slash, `DATA_EXPORT_v2` uses capitals, underscores and a digit, and `admin.tools.list` is namespaced with dots. None contains a space or comma, and all stay within 1 to 64 characters. These examples come from a Final proposal kept as a historical record; the current MCP specification and changelog define the authoritative requirements.